**A repository is missing while setting up Code Review**

An admin setting up Claude Code's Code Review on claude.ai looks for a repository in the **Add a repository** dialog and finds it in neither the list nor the search. The dialog shows nothing beyond what the Claude GitHub App can reach, so the fix is to install that app. With an empty list, the control is a button in the dialog itself. With some repositories showing, the admin opens the GitHub organization filter menu and looks at the bottom. In both places the label is **Install GitHub App**.